As a consultant, Helene moves between clients on bitbucket.org, Bitbucket Data Center, and Azure DevOps. Each client has a review bot, and Claude Code skips its comments while it follows up on her pull requests after `/ship` or `/steward`. That follow-up is called a watch.

Typing `/steward +` and the bot's name adds it, but each host identifies the bot differently:

- **bitbucket.org**: the display name, with spaces and punctuation removed. In a public repository, the bot also has to be a default reviewer.
- **Bitbucket Data Center**: the name at the end of its profile's web address.
- **Azure DevOps**: its sign-in email address or account ID.

For a bitbucket.org bot displayed as "Code Checker (CI)", Helene types `/steward +CodeCheckerCI`. A session with a limited watch doesn't support adding a bot at all.